**What server-side fallback costs on the Claude API**

Server-side fallback is a Claude Platform feature in which the API retries a refused request on another model and hands back a single response. The feature is in beta. Requests opt in with the beta header `server-side-fallback-2026-07-01`, and it runs on two platforms, both in beta: the Claude API and Claude Models on Google Cloud (Anthropic managed).

One request can involve several attempts, where an attempt means one model's try at the request. Anthropic adds no fee for the retry mechanism. Billing works attempt by attempt, and the price of each one is the normal price of whichever model ran it. A request that starts on one model and finishes on another can therefore be charged at two different sets of rates.

Whether a given attempt appears on the bill depends on how it ended:

- An attempt that answered the request is billed.
- An attempt that began writing and then declined is billed. The charge covers the partial output even when the response is non-streaming and leaves that output out.
- An attempt that declined before writing anything is billed only when the refusal belongs to one of the billed categories.
- An attempt that never ran, because sticky routing skipped it or because it couldn't start, costs nothing.

Sticky routing is the behavior that lets later turns of a conversation skip the first model when the request still carries the `fallbacks` field.

The second case is easy to overlook. A developer using non-streaming calls sees one returned message, yet may also be paying for text from the first model that the response omitted.